The setup file for Enterprise Frontier Safeguards customer-owned storage (beta), which you get from the Claude Console, creates the Amazon S3 bucket with these settings:

* Versioning is on.
* Default encryption uses the bucket's KMS key, named by its key ARN, with S3 Bucket Key on.
* Public access is blocked.
* ACLs are off (`BucketOwnerEnforced`).
* S3 Object Lock is off.